**What the Coinbase plugin includes**

The Coinbase plugin in the Claude marketplace on claude.com includes two skills. One is named `coinbase` and the other is named `coinbase-mcp`. The `coinbase` skill finds the right Coinbase product and loads its workflows. The `coinbase-mcp` skill connects hosted Coinbase MCP (Model Context Protocol) through native OAuth, verifies access, and uses the tools that the selected client exposes.